**Where fast mode is configured for an agent**

Fast mode is not something every model has, so the first question for a Claude Managed Agents developer is whether the agent's model offers it. For a model that does, fast mode is configured as part of the model settings: the agent's `model` field is written as an object, with the model ID under `id`. The key that requests fast mode is `speed`, with the value `"fast"`:

```json
{"id": "claude-opus-5-5", "speed": "fast"}
```